**Our company used the Claude Science desktop app on a Team plan. Which Anthropic agreement covered that?**

Anthropic's Commercial Terms covered it. For Team and Enterprise users, use of the Claude Science desktop app was subject to the Commercial Terms, published at anthropic.com/legal/commercial-terms. The governing agreement depended on the plan, so Pro and Max users fell under the Consumer Terms of Service instead. The desktop app itself has since closed: access ended on December 16, 2026, and on January 8, 2027 for Enterprise, and Claude Science is now in Claude.